**What "research preview" means in practice for Managed Agents dreams**

Over many sessions, an agent's memory store collects duplicates, contradictions and stale entries. Dreams, a feature of Claude Managed Agents on the Claude API, have Claude rebuild that memory into a separate output store. The feature's status is research preview, and a developer meets that status in several places.

The first is access. It is requested through the form at https://claude.com/form/claude-managed-agents.

The second is headers. The Claude API uses beta headers to expose experimental features and new model capabilities ahead of their arrival in the standard API. For dreams, two are listed as required: `managed-agents-2026-04-01` and `dreaming-2026-04-21`. Code that goes through the SDK does not pick among headers, because the SDK attaches the correct one to every dream, session and memory store call.

The third is model coverage, which is selective:

| Family | Versions that support dreams |
| --- | --- |
| Claude Fable | 5.2, 5.1, 5 |
| Claude Opus | 5.6, 5.5, 5, 4.8, 4.7 |
| Claude Sonnet | 5.6, 5.5, 5, 4.6 |
| Claude Haiku | 5.5 |

The fourth is throughput. For as long as the preview lasts, dream creation is subject to the default rate limits. A team that needs more contacts support at https://support.claude.com.

The recommended adoption path is gradual. A first dream takes a handful of sessions, and its output store is reviewed for curation quality. Larger batches follow once that quality is satisfactory, because cost climbs roughly linearly with the number of input sessions and their length.